**What travels between the models: a short lesson on Claude multimodel patterns**

When two Claude models share a job, something passes from one to the other. Identifying what passes is a quick way to tell apart the two patterns that are common on Claude Platform.

| Pattern | What is handed over | Sender | Receiver |
| --- | --- | --- | --- |
| Executor with advisor | Hard decisions, by escalation | Executor | Advisor |
| Orchestrator with workers | Bulk work, by delegation | Orchestrator | Lower-cost workers |

Both rows are multimodel strategies, and both rest on the same economics. A lower-cost model works alongside a frontier model, and the bill shrinks because the majority of tokens fall under the lower rate.

The second row shows the idea directly. Picture a publisher that needs short descriptions for thousands of archived photographs, grouped into themed collections. An orchestrator plans the collections and hands out the descriptions. The workers write them. Writing descriptions is the bulk of the job, so it goes to the lower-cost models.

The publisher still has to pick a worker model. Claude Haiku 5.5 is the latest Haiku model, and its example use cases include high-volume intelligent processing and subagent tasks. Claude Sonnet 5.6 is the latest Sonnet model, and its example use cases include content creation and visual understanding. Each of these two versions comes with documented breaking changes and behavior differences, and Claude Haiku 5.5 adds new features as well, so those details belong in the publisher's review. Benchmark tests on the publisher's real prompts and photographs can then show how the two models compare on accuracy and response quality.